**Replacing whole state objects and other design habits**

When an action in the email agent demo from anthropics/claude-agent-sdk-demos changes stored component data, the recommended approach is to pass a complete replacement object to `set`:

```typescript
const newState: MyState = { ...state, count: state.count + 1 };
await context.uiState.set(stateId, newState);
```

This practice is called using immutable updates. It goes with three other design guidelines for the demo's UI State and Components System. The data should have a shallow, flat shape. A TypeScript interface such as `MyState` should describe it. Its template's `initialState` should always hold sensible default values.